Writing retained data into a customer-held Enterprise Frontier Safeguards (EFS) bucket on Amazon S3 is handled by a role with three S3 permissions: putting objects (`s3:PutObject`), aborting a multipart upload (`s3:AbortMultipartUpload`) and listing an upload's parts (`s3:ListMultipartUploadParts`). They apply to the `slab/` and `media/` folders, at the top level and under `safeguards-data/`. The role may use the bucket's key for `kms:GenerateDataKey` and `kms:Decrypt` only via S3, enforced by `kms:ViaService`. The Terraform setup file names this policy `anthropic-ingest`.